**`stop_reason` values to cover under Resumable Messages**

`stop_reason` drives the next step whenever a response has no `available` resumption token. With Resumable Messages (a Claude API beta) enabled, every response includes `stop_details`, so the client looks there for the token first. If none is available, the values to handle include:

* `end_turn`, where the turn ends
* `tool_use`
* `refusal`
* `schema_enforcement_failed`
* `model_context_window_exceeded`
* `max_tokens`, `server_timeout` and `pause_turn`

`end_turn` is one example of a value that ends the turn, not the only one.